Confirmation that a Claude Managed Agents (beta) session has received a rubric-graded goal comes back as a copy of what the client sent. The returned copy includes a `processed_at` timestamp and an identifier that looks like `outc_01a...`. Grader events emitted afterward, namely `span.outcome_evaluation_start`, `span.outcome_evaluation_ongoing` and `span.outcome_evaluation_end`, carry that same field. The echoed event is `user.define_outcome`, and the identifier is `outcome_id`, spelled `outcomeId` in the Java SDK, `outcomeID` in PHP and `OutcomeID` in C# and Go.